**From a JSON string to rows a script can sort**

Your application answers a database query with text such as `[{"customer_id": "C1", "revenue": 45000}]`. Before code written by Claude Sonnet 5.6 can rank customers, it needs that string as Python objects, so it wraps the tool call in `json.loads`. The call itself is an awaited function that receives one dict holding the tool's input:

```python
rows = json.loads(await query_database({"sql": "<sql>"}))
top_customers = sorted(rows, key=lambda x: x["revenue"], reverse=True)[:5]
```

Calling tools this way from a code execution container is programmatic tool calling, available on the Claude API with the `code_execution_20260120` tool version or later.